`ending_at`, the end of the range requested from Claude usage and cost reports, must sit on a bucket boundary and at or before a `data_refreshed_at` already seen. The start must be on a boundary too, and both sides of a before/after comparison need the same API and bucket width. For same-day tokens, a Console organization can read `usage_report/messages` with hourly buckets on both sides. No legacy report has today's dollars: read them from `/analytics/cost` once its `data_refreshed_at` covers both sides.